# Troubleshooting: two positional IDs fail for skill versions and tunnel certificates

**Applies to:** the beta resources `client.beta.skills.versions` and `client.beta.tunnels.certificates` in the Anthropic Python SDK.

**Symptom.** Calls such as these are rejected by Python because they pass too many positional arguments:

```python
client.beta.skills.versions.retrieve(skill_id, version)
client.beta.tunnels.certificates.archive(tunnel_id, certificate_id)
```

**Cause.** Methods that address one version or one certificate put the child's identifier first and the parent's identifier after a bare `*`, which makes the parent keyword-only. For skill versions, the signature `(version, *, skill_id)` applies to three methods. `retrieve` sends GET /v1/skills/{skill_id}/versions/{version} and returns a `BetaSkillVersion`. `delete` sends DELETE to that path and returns a `BetaDeletedSkillVersion`. `download` sends GET /v1/skills/{skill_id}/versions/{version}/content and returns a `BinaryAPIResponse`. For tunnel certificates, `(certificate_id, *, tunnel_id)` applies to `retrieve` (GET /v1/tunnels/{tunnel_id}/certificates/{certificate_id}) and `archive` (POST /v1/tunnels/{tunnel_id}/certificates/{certificate_id}/archive), which both return a `BetaTunnelCertificate`.

**Fix.** Pass the child first and name the parent.

```python
client.beta.skills.versions.retrieve(version, skill_id=skill_id)
client.beta.tunnels.certificates.archive(certificate_id, tunnel_id=tunnel_id)
```

**Calls that need no change.** The `create` and `list` methods have only the parent ID in their paths, and they take it as the first argument. On skill versions, `create(skill_id, **params)` posts to /v1/skills/{skill_id}/versions and returns a `BetaSkillVersion`, and `list(skill_id, **params)` sends GET to the same path and returns a `SyncPageCursor[BetaSkillVersion]`. On certificates, `create(tunnel_id, **params)` posts to /v1/tunnels/{tunnel_id}/certificates and returns a `BetaTunnelCertificate`, and `list(tunnel_id, **params)` sends GET there and returns a `SyncPageCursor[BetaTunnelCertificate]`.